Newly promoted from design, Tomás has never written a quarterly goal with measures attached and wants a model to copy. The metrics-review skill in Anthropic's product-management plugin gives a sample OKR, pairing a qualitative Objective with quantitative Key Results:

```
Objective: Make our product indispensable for daily workflows

Key Results:
- Increase DAU/MAU ratio from 0.35 to 0.50
- Increase D30 retention for new users from 40% to 55%
- 3 core workflows with >80% task completion rate
```

The Objective contains no number. Two Key Results move a metric from a baseline to a target. The DAU/MAU ratio is the fraction of monthly users who come back daily, and D30 retention is the percentage of users who return after 30 days. The third sets a task completion rate for core workflows. These figures are illustrations, so Tomás borrows the shape and supplies his own.